**Q: When Claude grabs a file from one of my connected apps, where is it stored, and what decides how long it's kept?**

That depends on where you're working. With file transfers through connectors, which are in beta, files you attach or save in a Claude chat or cloud session stay with that chat or session. They're retained and deleted according to Anthropic's data retention practices, either those for consumer plans or those for Team and Enterprise plans.

Files that Claude Code saves to your computer are stored on your computer, in a `connector-downloads` folder under `~/.claude/projects`. By default, Claude Code deletes those saved files after 30 days.